**Approving a tool call from `canUseTool` (TypeScript Agent SDK)**

To let a tool call go ahead, the `canUseTool` callback of a TypeScript Agent SDK app needs to return nothing more than `{ behavior: "allow" }`. An approval can carry extra data: tool input as a `Record<string, unknown>` in `updatedInput`, a `PermissionUpdate[]` in `updatedPermissions`, a `toolUseID` string and a `decisionClassification`. Updates, rules and directories in `updatedPermissions` must total 4,096 or fewer, or Claude Code denies the call. This object is the allow branch of the `PermissionResult` union.

```typescript
canUseTool: async (toolName, input, options) => ({
  behavior: "allow",
  updatedInput: input,
  updatedPermissions: options.suggestions
})
```